# Design note: running web search in an inference gateway for Claude Desktop on 3P

**Context.** Claude Desktop on third-party (3P) can send inference through a custom gateway. If that gateway is able to execute search itself, it can serve Web Search too, an arrangement called gateway-side search.

**Why the gateway.** The search key lives in the gateway and never reaches end-user devices. The setup belongs in the gateway's own configuration.

**LiteLLM path.** For LiteLLM proxy server, enable `websearch_interception` in `callbacks` and give the proxy a search backend. When the model issues a `web_search_20250305` request, the gateway intercepts it, runs the search, and returns results to the app.

**Translating gateways.** A gateway that converts between API formats, such as Anthropic to OpenAI chat completions, needs extra work. `web_search_20250305` is an Anthropic server tool, and chat completions has no equivalent. The translation layer must handle it explicitly:

1. Run the search when the model requests it.
2. Emit `server_tool_use` and `web_search_tool_result` blocks in the response.

A reference implementation is available on request from your account team.

**Data handling.** Behind a gateway, the query counts as conversation content and is covered by that provider's data handling. The same holds for Microsoft Foundry, the Anthropic API, Claude Platform on AWS, and Claude Models on Google Cloud (Anthropic managed). For Amazon Bedrock, Anthropic receives no search queries under any web search option.

**Audit.** Each search is recorded as a `tool_result` event in the task or Code session telemetry sent to your OTLP collector. Gateway-side and provider-side searches show up as `WebSearch` events. Add `toolDetails` to `otlpContentCapture` to capture the tool input, which holds the query text, with long values truncated.